Monday morning, an engineer inherits a colleague's projects on Modal and has no idea what is deployed or what is still running. She also doesn't know the platform well and expects to look things up as she goes.

The Modal connector for Claude addresses both gaps. Claude can list her Modal apps, which tells her what exists in the workspace. It can check on function calls and Sandboxes that are running, which tells her what is active. It can also search the Modal docs while it works, so an unfamiliar term can be looked up in the middle of a job.

After adding the connector to Claude and signing in, she can ask Claude to list the apps first and then check on the running function calls and Sandboxes.